Reasoning that Anthropic is an outside party, a developer at a freight-brokerage firm goes hunting for an account number to type into the AWS KMS wizard, so that Claude can use the key for the firm's rate-lookup assistant. He also plans to append his own JSON below the policy the wizard generates.

Neither move is right for a customer-managed encryption key (CMEK) on Claude Platform on AWS. The key policy he wrote already grants access to the AWS service principal `aws-external-anthropic.amazonaws.com`. The last wizard steps go like this:

1. In **Define key usage permissions**, select no key users, add nothing under **Other AWS accounts**, and click **Next**.
2. In **Edit key policy**, click **Edit**, replace the whole policy with his own, and click **Next**.
3. In **Review**, click **Finish**.